An agent that talks to an OAuth-protected MCP server and also runs an authenticated command-line tool needs two kinds of secret, and Claude Managed Agents keeps both in the same kind of resource. The OAuth token is auto-refreshed by Anthropic from the stored refresh token, while the command-line tool is served by an `environment_variable` credential. That resource is the vault: the developer adds each credential with `client.beta.vaults.credentials.create` and attaches vaults to the session via `vault_ids`.